Seven fixed sections make up the instructions of a knitting pattern assistant: abbreviations, yarn weights, sizing charts and so on. Its author plans to flag all seven for reuse in every Claude Messages API call.

Claude prompt caching allows at most 4 cache breakpoints per prompt, where a breakpoint is a block carrying `"cache_control": { "type": "ephemeral" }`. Seven markers exceed that limit, and this prompt probably needs only one. The author can put `cache_control` on the seventh section, the end of the static content. Automatic prefix checking then finds the longest prefix that a prior request already wrote to the cache, so once the first call has written that entry, later calls read all seven sections from it.

The check finds only entries that were really written, within 20 positions of the breakpoint. Extra breakpoints are useful when sections change at different frequencies.